# Architecture decision record: route Claude API calls through our back end

**Status:** accepted.

**Situation.** Our single-page recipe planner needs to call the Claude API. A prototype sent the requests straight from the browser.

**Forces.** Browsers add an `Origin` header to such requests. When that header is present and an organization or workspace setting blocks direct browser requests, the API replies 401 with a message that opens `CORS requests are not allowed for this Organization`. One of two endings follows:

- `because of custom retention settings` appears only for data retention arrangements, such as zero data retention (ZDR).
- `because of its settings` appears for any other setting that blocks browser requests.

The prototype received the second ending. Under either wording the credential is fine, and no edit to the browser request will get it accepted.

**Options considered.**

1. *Issue a new API key.* Rejected, because the key is not the cause.
2. *Adjust the browser's request.* Rejected, because no such change fixes this 401.
3. *Send the request from our own back end.* Chosen. The page calls our server, and our server calls Claude.

**Consequences.** The CORS message can no longer explain a 401 `authentication_error` once our server sends requests without an `Origin` header, so the remaining suspect is the credential. Which credential depends on where the server sends its calls:

- With an API key, the key may be malformed, revoked or expired.
- On Claude Platform on AWS, the AWS credentials or the SigV4 request signature can also be at fault.
- On Claude Models on Google Cloud (Anthropic managed), the Google Cloud credentials can be the problem.

The server will log the full error message of every 401 along with the status.